**OpenSTAAD MCP Server: tools**

The OpenSTAAD MCP Server, made by Bentley Systems Inc. to let Claude interact with STAAD.Pro models through the OpenSTAAD API, exposes five tools. Its Claude marketplace listing names them in this order:

- `discover_api`
- `read_skills`
- `list_instances`
- `execute_code`
- `get_status`

These five names make up the whole Tools list on the plugin's page.